A junior developer at a recruiting agency has been asked to let candidates join Zoom interviews from the agency's site. The backend runs on Node.js, and she wants working code for producing the signed pass that admits each candidate.

The Meeting SDK authorization reference in the Zoom plugin, from Anthropic's knowledge-work-plugins repository, gives a server-side Node.js example. It uses the `jsonwebtoken` package to create a JWT (JSON Web Token) signature.

```javascript
const jwt = require('jsonwebtoken');

function generateSignature(sdkKey, sdkSecret, meetingNumber, role) {
  const iat = Math.floor(Date.now() / 1000) - 7200; // 2 hours ago
  const exp = Math.floor(Date.now() / 1000) + 10;   // 10 seconds from now
  
  const payload = {
    sdkKey: sdkKey,
    mn: meetingNumber,
    role: role,
    iat: iat,
    exp: exp,
    tokenExp: exp
  };
  
  return jwt.sign(payload, sdkSecret, { algorithm: 'HS256' });
}
```

The function takes the SDK Key, the SDK Secret, the meeting number and the role. It builds a payload of six claims and signs it with the secret using the HS256 algorithm. Candidates joining as attendees get `role` 0.